# Questions and answers: self-hosted Managed Agents workers on AWS and Google Cloud

In Claude Managed Agents (beta), a `self_hosted` environment relies on a worker, your process that polls for work and runs the agent's tools. These answers cover Claude Platform on AWS and Claude Models on Google Cloud (Anthropic managed).

**Can I use an environment key generated in the Console?**
No, on either platform. Such keys fail against the AWS endpoint, and they do not work on Claude Models on Google Cloud (Anthropic managed).

**What does the worker use on Claude Platform on AWS?**
Either AWS IAM (SigV4) or an API key that the AWS Console generates. The worker's principal must have the managed policy `AnthropicSelfHostedEnvironmentAccess` attached.

**And on Claude Models on Google Cloud (Anthropic managed)?**
Google Cloud credentials, with `roles/claude.user` granted on the project. `roles/claude.admin` satisfies the requirement as well, at the price of added organization-level access.

**Can I limit that Google Cloud role to one workspace?**
The role reaches all workspaces in the project. A team that needs separate access should be given a project of its own, which brings a separate Anthropic organization with it.

**My stack is Java. Is there a worker helper?**
No. `EnvironmentWorker` and the poller exist only for Python, TypeScript and Go, and are absent from the Java, Ruby, PHP, C# and Rust SDKs. Run the worker with one of the three supported SDKs or with the `ant` CLI.

**Does that advice hold on Google Cloud?**
It does not. Claude Models on Google Cloud (Anthropic managed) is the exception, with no support for the SDK helpers or `ant beta:worker`. There you write a worker that calls the Environments Work endpoints directly.